A logistics company's PHP service needs to reach a Claude API path that has no matching method in the SDK. The developer wrote a separate HTTP call for it and is now copying credentials and retry logic into that side code.

The Anthropic PHP SDK can make such calls itself. `$client->request` sends a request to an undocumented endpoint while keeping authentication, retries and the client's other features, so none of that logic needs a second copy.

```php
$client = new Client();

$response = $client->request(
    method: 'post',
    path: '/undocumented/endpoint',
    query: ['dog' => 'woof'],
    headers: ['useful-header' => 'interesting-value'],
    body: ['hello' => 'world']
);
```

The named arguments give the HTTP method, the path, the query parameters, additional headers and the body. The values shown are placeholders, and the developer swaps in the real path and fields that the logistics service needs.